**Deleting inactive Code sessions to free disk space: a version difference**

Deleting inactive Code sessions together with their conversations was once part of disk cleanup in Claude Desktop on third-party (3P), in addition to removing Git worktrees. That option existed in versions before 6.28899.2. From that version on, the cleanup of Code sessions takes only the worktrees of the sessions that the user selects and leaves the conversations in place. The feature in both cases is the **Storage** window.